The example 200 response of the Claude API's beta Run Deployment Now endpoint has eight top-level fields: `id`, `agent`, `created_at`, `deployment_id`, `error`, `session_id`, `trigger_context` and `type`. The last is set to `"deployment_run"`.

```json
{
  "id": "id",
  "agent": {
    "id": "agent_011CZkYqphY8vELVzwCUpqiQ",
    "type": "agent",
    "version": 1
  },
  "created_at": "2019-12-27T18:11:19.117Z",
  "deployment_id": "deployment_id",
  "error": {
    "message": "message",
    "type": "environment_archived_error"
  },
  "session_id": "session_id",
  "trigger_context": {
    "scheduled_at": "2019-12-27T18:11:19.117Z",
    "type": "schedule"
  },
  "type": "deployment_run"
}
```

Three of these fields, `agent`, `error` and `trigger_context`, are nested objects.